**Which MCP calls got caching fields?**

*Quick one: which methods does the MCP list-caching proposal touch, and what does it add?*

SEP-2549, a Model Context Protocol (MCP) proposal created 2026-04-09 and now Final, adds two fields that support caching: `ttlMs`, a time-to-live in milliseconds, and `cacheScope`, which says who may cache the response. They go on the result objects of five methods:

- `tools/list`
- `prompts/list`
- `resources/list`
- `resources/read`
- `resources/templates/list`

Notice that `resources/read` is included even though the proposal's title, "TTL for List Results", mentions only lists. The SEP records the design as accepted, so check the current MCP specification for any later changes.